**When `incomplete_content` is empty**

`incomplete_content` is the list in which Resumable Messages, a Claude API beta, shows the unfinished block of a response that stopped at `max_tokens` or the server timeout. It has no items in two situations. In the first, the stop lands between blocks, so nothing is unfinished. In the second, the stop lands inside a `redacted_thinking` block: that block has no `incomplete_` type, and so it can't be listed.